Four qualities of AI use are grouped under one term in Claude Academy's course for students: being effective, being efficient, being ethical and being safe. A student who works with AI in all four of these ways has the skill that the course calls AI Fluency. The term also gives the course its name, AI Fluency for Students.